A consultant on a Max plan pressed the fix key on her usage screen, and the screen closed with a message instead of applying anything:

```text
Nothing was sent. Turn off Remote Control to use fixes.
```

The `f` shortcut in Claude Code `/usage` (v2.1.305 or later), which has Claude Code act on usage recommendations, does not work while Remote Control is connected. Normally the footer then shows no `f` hint at all. She saw the hint because Remote Control connected after she had already opened `/usage`, and so pressing `f` closed the screen with that message.

To get the fixes applied, she disconnects Remote Control, runs `/usage` again at the Claude Code prompt, and presses `f` once more.